**`run_one` and failure isolation in the fan-out**

`run_one` is the helper inside `run_workflow` that dispatches one prompt in Anthropic's Python orchestration-mode example for the Claude API, where subtasks run as parallel subagents. It isolates failures by wrapping the journaled subagent call in `try`/`except Exception`. A broken subagent degrades to an error string in place of its result, and the run continues.

```python
def run_one(prompt: str) -> str:
    try:
        return journaled(prompt, lambda: run_subagent(model, prompt))
    except Exception as error:
        ...  # return an error string
```